Sending conversation data to Anthropic is part of submitting feedback from Claude Code, and that is the reason feedback submission is unavailable under Zero Data Retention (ZDR). A developer in a ZDR-enabled organization on Claude for Enterprise therefore cannot report a problem or share a conversation through the feedback commands, which are `/feedback`, `/bug` and `/share`.